By default, Claude in a Google Docs, Sheets, or Slides sidebar reaches only the file it was opened in, a limit that Google enforces on the beta Claude for Google Workspace extension. Two things lift that limit. Connecting the Google Drive MCP, which starts turned off, lets Claude see other files. Access to read, change and delete every spreadsheet you can open, from any of the three apps, comes when you or an admin grants the Sheets permission for native Google charts.